An integrations developer has confirmed three times that a webhook is configured correctly, yet no messages arrive, and he is about to open the config a fourth time. The deploy-rollout triage reference in Anthropic's On-Call Kit recommends a different step. It builds a "paper checks" table listing everything that should make the system work, with each item verified. In its fictional webhook incident the rows were: the webhook URL present in the config template, the receiver endpoint up, the receiver's auth config listing the deploy system's service account, and the last template apply succeeded. All four were green, and zero deliveries were observed. The reference calls this table "the signature move": when every check passes and the thing still doesn't work, stop re-checking config and go read what actually arrives. For the developer, that means opening the receiver's access log.